A Console Admin API key (`sk-ant-admin01-...`) is the credential that the Claude Code Analytics API uses. An organization admin creates the key on the Admin keys page in the Claude Console, at https://platform.claude.com/keys/admin-keys. The Claude Code Analytics API is part of the Admin API and reports daily Claude Code productivity metrics. This key type has a limit: it cannot call the Claude Enterprise Analytics API, which takes an Analytics API key instead.